**We have Opus deployments of several vintages behind Amazon Bedrock's `bedrock-runtime` endpoint. Where does the line fall for thinking titles?**

Seven Opus versions are listed with beta thinking titles on that endpoint: Claude Opus 5.6, 5.5, 5, 4.8, 4.7, 4.6 and 4.5. A thinking title is a short status line that streams over the Messages API while Claude reasons.

The line you care about sits between 4.7 and 4.6. Claude Opus 4.6 and Claude Opus 4.5 might reject the `thinking-display-titles-2026-12-01` header with a 400 error, since on `bedrock-runtime` that warning applies to Claude 4.6 and earlier models. Opus 5.6, 5.5, 5, 4.8 and 4.7 are listed without it. For the two older deployments, handle a 400 by omitting the header and using a display value other than `"titles"`.